**`client.models.retrieve` and `client.models.list` in Ruby after the 2026-10-21 upgrade**

`client.models.retrieve` and `client.models.list` are the non-beta Models methods of the Claude Ruby SDK. In the release for API version `2026-10-21` they no longer take `betas:`. Passing the keyword anyway does not raise, but the request goes out without the `anthropic-beta` header that it used to set. The same methods on `client.beta.models` still send betas, and they return `Anthropic::Beta::BetaModelInfo` where the non-beta ones return `Anthropic::ModelInfo`.

```ruby
page = client.beta.models.list(betas: [beta])
```